Members of a book club's website kept pasting the whole invitation link into the box that asked only for a meeting number, and the volunteer who maintains the site wanted the page to cope with that.

The Zoom Meeting SDK Web skill in the partner-built Zoom plugin (Anthropic's knowledge-work-plugins repository) includes a helper for this case. A Zoom meeting number is 9 to 11 digits long. The helper listens for the `input` event on the meeting number field, runs a `replace` that strips non-digit characters, and then keeps the first run of 9 to 11 digits it matches.

```javascript
document.getElementById('meeting_number').addEventListener('input', (e) => {
  let meetingNumber = e.target.value.replace(/([^0-9])+/i, '');
  if (meetingNumber.match(/([0-9]{9,11})/)) {
    meetingNumber = meetingNumber.match(/([0-9]{9,11})/)[1];
  }
});
```

Because the regex `/([0-9]{9,11})/` has a capture group, index `[1]` of the match is the number itself.